Dividing Claude cost by Claude tokens gives a misleading rate for an organization with a commitment, if both numbers come from the beta Usage and Cost Analytics API. Committed requests raise the counts on `/v1/organizations/analytics/usage` yet add no token cost on `/v1/organizations/analytics/cost`, and the analytics data leaves out the commitment fee altogether. These are Priority Tier requests, and the usage endpoint identifies them with `service_tier: "priority"`.